"What will I get if the enrollment number can't be computed for my design?" asks a device engineer. His trial is meant to show that his catheter performs no worse than the control, which makes it a non-inferiority trial.

In the clinical-trial-protocol skill, part of Anthropic's life-sciences repository, Claude is told to treat this case with the same fallback that it uses when the sample size calculator script fails. The enrollment target comes from similar trials found during the skill's earlier research, with a prominent disclaimer attached.

Claude is also told to show the warning for a failed sample size calculation, with the error message placeholder replaced by this sentence: "The calculator cannot size non-inferiority trials because it takes no non-inferiority margin." The engineer therefore sees the specific reason that `scripts/sample_size_calculator.py` was not run for his trial.